Consider an agent on Claude Sonnet 5.6 that shortens an old message to save space, then replays the `thinking` blocks that followed it. By default, the Messages API refuses that request with a 400 error containing the words "bound to a different conversation". Swapping the system prompt or modifying the tools ahead of a replayed block triggers the same failure. The rule behind all three cases is called the prefix check, and it requires the content preceding a returned thinking block to stay unchanged.